**Pointing a Python agent at a project folder**

To have an agent built with the Claude Agent SDK for Python use a given folder as its working directory, supply that folder's path in the options. Code that already holds a `pathlib.Path` can pass it without converting it, and a string such as `"/path/to/project"` works too. The `ClaudeAgentOptions` field for this is `cwd`.

```python
from pathlib import Path
from claude_agent_sdk import ClaudeAgentOptions

options = ClaudeAgentOptions(cwd=Path("/path/to/project"))
```